**Q: Quick way to verify my MCP hostname's DNS is OK for a claude.ai connector?**

Run a lookup from a machine that is outside your own network:

```bash
dig +short your-server.example.com
```

A public DNS lookup service works as well. The location matters because claude.ai connectors run on Anthropic's infrastructure, and a hostname can resolve differently inside your network than it does externally. Then read the full output: every address returned has to be globally routable. A single private address (such as one in `192.168.0.0/16`), carrier-grade NAT address (`100.64.0.0/10`), loopback or link-local address causes Claude to reject the connection with "Couldn't reach the MCP server," even when public addresses appear alongside it.